A financial analyst wonders whether he must list every word a colleague might type so that Claude picks up his custom instructions. Anthropic's guide "How to create Skills" says that triggering does not work that way. A skill is a set of custom instructions in a SKILL.md file, and its description field says when it should activate. Claude weighs those descriptions against the user's request to judge relevance. The guide states that this "isn't keyword matching," because Claude understands semantic relationships. There is still a warning: vague descriptions reduce triggering accuracy. The analyst should therefore be specific rather than exhaustive about vocabulary. The guide's weak example, "This skill helps with PDFs and documents," gives Claude little, while its strong example names verbs, use cases and boundaries.